**At most 100 per page when listing Drive files**

The ceiling for `pageSize` is 100 when listing or searching files in the Google Drive API v3, and a larger value is clamped, according to the google-drive-api skill's reference in the claude-tag-plugins repository. The same call accepts `pageToken`, the search parameter `q`, `fields`, `orderBy`, `driveId`, `includeItemsFromAllDrives` and `supportsAllDrives`. Its `corpora` parameter is one of `user`, `drive`, `allDrives` or `domain`, while `spaces` is `drive` or `appDataFolder`. The endpoint in question is:

```
GET /files
```